Farah, reviewing a colleague's pull request, sees new code that refuses Model Context Protocol (MCP) requests whenever the headers and the JSON body disagree. It looks like redundant work to her, since the server already knows what to do from the body.

The check exists because different components may trust different parts of the request. MCP proposal SEP-2243, created 2026-02-04, mirrors fields such as the method and tool name into Streamable HTTP headers, and it requires servers and intermediaries that process the body to reject mismatches. Its reasoning is that split sources of truth can cause security vulnerabilities and errors. A load balancer or gateway might route using `Mcp-Name`, while the MCP server executes whatever the body names, so the two act on different requests. Farah should keep the check. SEP-2243 is a Final historical record, and the current MCP specification has authority.